**A $5 budget is used up: what happens after raising it**

Take a Claude Managed Agents (beta) session with a budget of "500", which is $5 because the amount is in cents. Its list cost reaches that figure and it goes idle with `budget_reached`. Setting the budget above what the session has consumed, or removing the budget, makes the paused work pick up by itself with no event from you. Any workflow run you had interrupted remains paused. For each run that the budget stopped, the stream shows `workflow_run.status_running`.